**Question:** I changed my prompt and p90 dropped by a second on the next run. That's a win, isn't it?

**Answer:** One run can't tell you, because Claude API latency is noisy. In the Claude Cookbook's latency guide, the unchanged baseline (Claude Opus 5.5 at medium effort, 154 tasks) produced a p90 TTLT of 10.6s, 11.2s and 12.2s across three rounds. TTLT is time to last token, the wait for the full response, here summed over a task's calls. That is a 1.6-second spread with nothing modified, larger than your one-second gain.

For that reason the cookbook calls a latency change significant only when a bootstrap test puts it at p < 0.05. Run your eval several times per configuration and test the difference the same way.